`report-pack` is a skill in Anthropic's Small Business plugin, stored in the anthropics/knowledge-work-plugins GitHub repository at `small-business/skills/report-pack/SKILL.md`. Its job is to deliver a business owner's custom recurring report pack, meaning the set of numbers that owner wants to see regularly, on a set cadence. The owner defines the pack one time, and from then on it is delivered on schedule without the owner being asked again.